**Inherited a Claude Fable 5.1 codebase and was told to move it to Claude Mythos 5.2. What should I search the repo for first?**

Two searches match the two migration steps named on November 9, 2026 for Claude Fable 5.2 and Claude Mythos 5.2.

First, before switching, find out whether the code changes `system`, `tools`, or earlier messages. This step exists because of the prefix check: on these models, a request that failed the check with `prefix_mismatch_behavior` unset got a 400 error on every account.

Second, search for `computer_20251124` and replace it with the computer use toolset. That earlier tool returned a 400 error on these models everywhere except Amazon Bedrock.

Confirm your access too, because Claude Mythos 5.2 was available only to organizations verified through Anthropic's verification programs.